**Data model notes: keeping your record of a linked customer accurate**

An app that uses Linked billing (Claude Platform OAuth, a Beta Service that can change and might not suit production use) keeps two IDs per customer: the user profile ID (`uprof_…`) and the `connection_id` (`ocon_…`) of the record that ties the customer's Claude organization to that profile. Many apps also keep their own "is linked" flag. Three events affect these fields.

**The customer leaves silently.** Customers may unlink your app whenever they choose from their Linked platforms page (platform.claude.com/keys/linked-platforms), and no notification comes from Anthropic. Your flag is only as fresh as your last check. Refresh it after a refused request, once you have looked for the cause, or just before billing, when the customer begins an action that charges them, or through a scheduled pass over all customers. A shorter interval surfaces the unlink earlier and sends more requests.

**The customer changes organization.** The profile ID survives and the connection ID does not. You unlink, unless the customer already has, and send them to approve with the same profile and scope so that the approver can approve for the other organization. Overwrite `connection_id` with the new value, and save the new OAuth tokens if you use them. The Console then shows the profile as **Linked** through the other organization.

**An unlink fails halfway.** When `POST /v1/user_profiles/{id}/unlink` answers `503`, some connections might not have ended. The connection IDs saved before that call are what you need to recover: send a revocation request to `auth.claude.com` for each. You can do so at any time, and a connection that the customer made after the failure is unaffected.